**Q: I heard tags are "free" when grouping costs because they don't count as dimensions. So they can't affect my date range or time buckets, right?**

They can. On the Claude API's beta endpoint `GET /v1/organizations/analytics/cost`, grouping by a tag has the same date-range limits as grouping by `claude_project_id`, which can be lower than the usual 31 days. For those limits, one `tags.claude_apps[<key>]` key counts as grouping by Project.

Combinations add more rules for such a key:

- Beside `claude_project_id`, it needs daily buckets or none.
- Beside a Project tag (`tags.claude_project[<key>]`) or another `tags.claude_apps[<key>]` key, it counts as another dimension for the date-range limits, though not toward the 5-dimension maximum of `group_by[]`.